A planning director at a retail chain has location data across many systems and a staff who already spend their working day in an AI assistant. She wants her analysts to be able to study where things are, see results on maps and build location-based applications without moving to a separate toolset.

One option in the Claude marketplace is CARTO, which carries the tagline "The Agentic GIS Platform". The listing states that CARTO "brings spatial analysis, visualization, and geospatial application development to enterprise teams." According to CARTO, its Agentic GIS platform delivers these three capabilities through the AI tools an organization already uses. For the director, that covers the analysis, the maps and the application work she had in mind. The CARTO listing offers an "Add to Claude" link for connecting it.